**System prompt patterns and AI-assisted generation for plugin agents**

Analysis, generation, validation and orchestration are four patterns for designing the system prompt of an agent in a Claude Code plugin. A developer who wants to define how an agent behaves, build an autonomous agent, or generate one with AI assistance using Claude Code's own prompt can find these patterns, together with validation rules, in a single skill. That skill is agent-development, from Anthropic's plugin-dev toolkit.